**In-app Google sign-in: where the refresh token is stored**

In-app Google sign-in is the option in which users of Claude Desktop on 3P authenticate to Google Cloud's Agent Platform (formerly Vertex AI) with their Google account. When the sign-in succeeds, the app stores the user's Google refresh token, the credential that it later exchanges for access tokens. The token is encrypted with the operating system's secure storage, which is Keychain on macOS and DPAPI on Windows. The app then closes the sign-in page.